**Porting note: the Managed Agents `budget` field across SDK languages**

Teams that prototype a Claude Managed Agents session in Python and then rewrite it in another language keep the same budget object but spell it differently. A session budget is a spend cap passed when the session is created. This Python version limits a session to $3:

```python
session = client.beta.sessions.create(
    agent=agent.id,
    environment_id=environment.id,
    budget={
        "type": "limit",
        "max_list_cost": {"amount": "300", "currency": "USD"},
    },
)
print(session.budget.max_list_cost.amount)  # 300
```

*Names that change.* C# and Go call the field `Budget` and the cap `MaxListCost`. Java and PHP write the cap as `maxListCost`.

*Values that stay.* The object has exactly two fields. `type` is always `"limit"`. The cap holds an amount and a currency, and the currency is an uppercase ISO-4217 code, with `USD` the only one supported.

*The type to preserve.* A port to a typed language invites turning the amount into a number, but it must remain a string, which ensures that float rounding never touches it. It counts whole US cents, has no leading zeros and is greater than zero, so `"300"` means $3 and `"50"` means 50 cents. A decimal such as `"25.00"` is rejected.

*Where the port can run.* Session budgets are in beta, under the header `managed-agents-2026-04-01`, on the Claude API, Claude Platform on AWS, and Claude Models on Google Cloud (Anthropic managed). Sessions are stateful resources whose transcripts persist until you delete them, and Managed Agents is not eligible for ZDR (zero data retention), apart from self-hosted Managed Agents under Legacy ZDR.